Validating a Kubernetes manifest from inside a Claude Code plugin can be done with a script addressed through the portable path variable `${CLAUDE_PLUGIN_ROOT}`:

```bash
bash ${CLAUDE_PLUGIN_ROOT}/skills/kubernetes-ops/scripts/validate-manifest.sh deployment.yaml
```

Three reference documents (`references/deployment-patterns.md`, `references/troubleshooting.md`, `references/security.md`) supply deeper detail on deployment patterns, troubleshooting and security hardening, and three sample manifests (`examples/basic-deployment.yaml`, `examples/stateful-set.yaml`, `examples/ingress-config.yaml`) are there to copy. The skill that points to all of these is Kubernetes Operations, an example in the enterprise-devops sample plugin from the plugin-dev advanced plugin example in anthropics/claude-plugins-official.